**Why an organization-installed plugin can't be turned off in `/plugin`**

Some plugins in Claude Code are put in place by your organization through managed settings instead of by you. They can still show up when you run `/plugin` and open the **Installed** tab, yet enabling, disabling, and uninstalling them from that tab isn't possible. You can recognize these plugins by their scope, which is shown as **Managed**.